**Is a plain `emptyDir` fine for the token my spiffe-helper sidecar writes for the Claude API?**

Make it memory-backed. A JWT-SVID, the signed identity token SPIRE issues for Workload Identity Federation, is a bearer credential, and an `emptyDir` with `medium: Memory` keeps it off the node's disk.

Wire up the Kubernetes pod this way:

* Run spiffe-helper as a sidecar container beside the application container.
* Mount the SPIRE Agent socket from the host into the sidecar.
* Mount the shared memory-backed volume at `/var/run/secrets/anthropic.com` in both containers.
* Set the environment variable below on the application container.

```text
ANTHROPIC_IDENTITY_TOKEN_FILE=/var/run/secrets/anthropic.com/token
```

That path assumes spiffe-helper uses the mount point as `cert_dir` and `token` as `jwt_svid_file_name`.